Before implementing a call such as `createQuote` or `getAllOrders`, a developer should confirm its exact scopes on the Zoom API Hub page for that operation. Each operation defines its own scope names, and those names are frequently granular ones. This advice comes from the notes in `commerce.md`, the Zoom Commerce API reference bundled with the Zoom plugin in the anthropics/knowledge-work-plugins repository.